**Marketing plugin for Claude Cowork**

The Marketing plugin for Claude Cowork helps create content, plan campaigns, and analyze performance across marketing channels. It also supports maintaining brand voice consistency, tracking competitors, and reporting on what's working. Where an admin manages plugins, it may not be available yet. In that case a user can skip installing it, because the prompt for an ad performance recap (analyze the campaign, build the deck, post a Slack digest, create a shared artifact) works without the plugin.